Log output from a fitness app's workout-plan generator prints `agent.message` over and over, yet every `if` in the Ruby handler evaluates to false. The developer wrote `event.type == "agent.message"`, which looks right when printed.

With Claude Managed Agents in the Ruby SDK (`client.beta`), the `type` of a received event is a Symbol, so a comparison with a String does not match. Write `:"agent.message"`. The same applies to two related values: `evaluated_permission`, which shows whether a tool call awaits a decision, and the stop reason on an idle event.

```ruby
event.type == :"agent.message"
event.evaluated_permission == :ask
event.stop_reason.type == :requires_action
```

In a `case ... in` block the pattern is `in :"agent.message"`. Outgoing events can look different: hashes passed to `client.beta.sessions.events.send_` are written with strings, as in `type: "user.message"`.